**Does a per-request `X-Api-Key` still override the client's key?**

*I've always built one Claude API client with a default key, then set `X-Api-Key` on individual calls to use a different one. Does that survive the upgrade to API version `2026-10-21`?*

It doesn't, in the Python, TypeScript, Go and PHP SDK versions for `2026-10-21`. The client's own key now travels in `Authorization`, so your `X-Api-Key` header replaces nothing, and the request carries both keys. These patterns are affected:

- Python: `extra_headers={"X-Api-Key": other_key}`
- TypeScript: `headers: { "X-Api-Key": otherKey }` in a request's options
- Go: `option.WithHeader("X-Api-Key", otherKey)`
- PHP: `'extraHeaders' => ['X-Api-Key' => $otherKey]`

The Claude API expects one credential per request. Override `Authorization` with `Bearer` followed by the other key, or pass `option.WithAPIKey(otherKey)` in Go.